Cowork's document editor became the place where Markdown files delivered by Claude open, starting with Claude Desktop v1.21459.0 (2026-07-14). Those files previously appeared in a plain-text preview, and the change took effect without flashing the old viewer first. In the same version, each document bar above the composer gained a live word count and a copy button.